**Q: We run a fintech watchlist, and an advance notice on open banking just came out. My understanding is that reg-feed-watcher would rate it review-worthy rather than top tier. Correct?**

Yes. The reg-feed-watcher skill in the regulatory-legal plugin of Anthropic's claude-for-legal repository instructs Claude not to classify an ANPR (Advance Notice of Proposed Rulemaking) or an RFI (Request for Information) as "always material", because the compliance impact is zero until a rule issues. Such a notice is classified as review-worthy if any of its issue areas touch the always-material categories in your watchlist. An ANPR on open banking in a fintech watchlist is the skill's own example of that case.